**Q: Does the claude-for-legal vendor review say anything about indemnities or "forever" confidentiality clauses running into local law?**

Both appear in the jurisdiction delta check of Anthropic's claude-for-legal vendor-agreement-review skill, where Claude compares the contract's governing law with areas of differing enforceability. For indemnification, the skill notes that some states void indemnification for the indemnitee's own negligence, the indemnitee being the party that the indemnity protects. For the confidentiality term, it notes that some jurisdictions limit "perpetual" confidentiality to a reasonable period. Neither item names particular states or jurisdictions, and each is tagged `[jurisdiction — verify]` so that the point is confirmed under the law governing the contract.